"Claude in Microsoft Foundry: Tool Integrations in Practice" is a claude.com webinar that explains how five tools work on Claude in Microsoft Foundry hosted on Azure. The five are tool search, the MCP connector, web search, web fetch and structured outputs. Beyond describing how each one works in that environment, the webinar covers how viewers can confirm that their own setup is correct.